A crossword publisher promises its editors that a clue-checking run will never cost a cent over the limit that the developer configured. Before that promise goes into the internal handbook, it needs a correction.

The limit is a session budget in Claude Managed Agents (beta). Its amount is in cents ("500" is $5), and it must be set in the request that creates the session. With async tools enabled, the agent makes tool calls from short scripts that it writes, and the server checks the budget at two points: before each model request, and when a script makes a call. Work that is already open can continue once the cap is reached. As a result, the session's list cost can end up above the budget. The handbook should describe the budget as a way to limit cost and tell editors that a run can pass it.